Each employee gets exactly one Claude product per day in a pet food maker's database, enforced by a unique constraint on person and date. Inserts began failing during a rollout.

The constraint assumes something that the Claude Enterprise Analytics API does not promise. A user of Chat and Cowork unified, which brings Cowork's features into claude.ai chat, can appear on the same day in the chat or Cowork counts and in the unified counts. Some of that user's activity, such as voice mode, can still be reported under chat or Cowork. Activity can also be split between products on the day the user starts using Chat and Cowork unified, and again on the day it is turned off for them. How it splits is not guaranteed.

The key should be person, date, and product, and no logic should depend on the proportions seen on a switch day.